PR Steward, the agent that works on open GitHub pull requests, is designed not to approve or merge them. For merging, that design isn't backed by a refusal from Anthropic's service: in an Anthropic-hosted environment, the service allows a merge request and leaves the decision to GitHub's branch rules. A team should set up branch protection that requires the approvals it wants before anything merges.